**FAQ: upgrading from Opus 4.8 or Opus 4.7 to Claude Opus 5 in the Claude API**

*My requests never set `thinking`. Does the upgrade change them?*
Yes. On Opus 4.8 and Opus 4.7, a request without `thinking` ran with no thinking. Claude Opus 5 has thinking on by default, so the same request runs adaptive thinking, just as if it had sent `{ type: "adaptive" }`.

*Can I get the no-thinking behavior back?*
Claude Opus 5 accepts `thinking: { type: "disabled" }`, provided that effort is `high` or lower. This TypeScript SDK fragment is valid for it:

```typescript
thinking: { type: "disabled" },
output_config: { effort: "medium" }
```

Changing that effort to `xhigh` or `max` makes the API return a 400.

*What is effort, and which values exist?*
Effort is the `effort` field of `output_config`. From lowest to highest, it accepts `low`, `medium`, `high`, `xhigh` and `max`.

*Which effort applies when I set none?*
Claude Opus 5 uses `high`. Claude Opus 5.5, Claude Opus 5.6 and Claude Sonnet 5.6 use `medium`. On those three models, `output_config.effort` is the control for thinking depth, since they reject both a thinking budget and disabled thinking. A team that may move on to them can state the effort explicitly.

*Thinking is running, so why is the thinking text blank?*
The `display` setting defaults to omitted on Opus 4.7+, which includes Claude Opus 5, and also on Sonnet 5+, Fable 5/5.1/5.2 and Mythos 5/5.1/5.2. Ask for the text explicitly:

```typescript
thinking: { type: "adaptive", display: "summarized" }
```